**Q: I'm new to this and writing my first prompt for a Python MCP server. Examples use `base.UserMessage`, but I have no idea where `base` comes from. What do I import?**

The `base` module holds the base message types that MCP server prompts are built from, and it is imported with this line:

```python
from mcp.server.fastmcp.prompts import base
```

Add the import before defining the prompt function. It provides `base.Message`, which appears in the function's return annotation as `list[base.Message]`, and `base.UserMessage`, which wraps instruction text in a user message, as in `return [base.UserMessage(prompt)]`. These types matter because a function decorated with `@mcp.prompt()` returns a list of messages that can be sent to Claude.